**Choosing a new limit for a paused job**

A game studio uses an agent to localize dialogue. The job has stopped at its spending cap with a few scenes left, and the producer asks how much to allow so that it can finish, or whether the limit can be dropped altogether.

A Claude Managed Agents session paused with `stop_reason: budget_reached` resumes through a budget update, in one of two ways. The first is changing the budget to a value above the consumed list cost. The comparison is with what has been consumed, so the new value may be higher or lower than the old cap. The `session.usage` event's `list_cost` shows the session's figure. The second is removing the budget:

```json
{ "budget": null }
```

Once either update is accepted, the paused localization work resumes automatically.